Five required columns are measured for their null rate when a payer's claims are loaded into the anthropics/healthcare fraud-detection skill: `claim_id`, `billing_npi`, `hcpcs`, `dos_from` and `allowed_amount`. Null rates are one of four kinds of check. The others compare row counts with the data the payer supplied, test value formats, and confirm that each `claim_lines.claim_id` has a match in `claims`. All four kinds belong in the payer's `validate.sql` script.